"When someone asks a chatbot about accounting software for small restaurants, do we even come up?" The founder of a four-person software company puts this question to his team, and nobody can answer it. He wants two things: a picture of where the company stands and a means of changing it.

Notra, a plugin in the Claude Marketplace, is presented as covering both. Its listing says that Notra "helps teams understand how their brand appears in AI search" and that it lets those teams make improvements. This is the listing's own description of the product. The founder's first question matches the understanding half of that claim, and his wish to change the result matches the improvement half. The plugin can be added to Claude from its marketplace page.